**Nested virtualization and Claude Desktop on Windows VDI**

Nested virtualization lets a virtual machine run inside a virtual desktop. On a Windows virtual desktop (VDI), Claude Desktop can be installed and started without it, and local, cloud and SSH sessions in the Code tab don't require it either. Two features do require it: Cowork and WSL sessions, because each uses a virtual machine inside the virtual desktop.